**Q: Any real numbers on what a first LLM judge run looks like with Claude models?**

Claude Academy's eval demo, recorded in August 2026 for the fictional consultancy Meridian, has some. The LLM judge, a second model that grades answers, first ran on 10 missing-risk cases, meaning reports with no risk section, where the expected answer is `null`. Across three models that came to 30 answers, and the judge agreed with the code grader on all 30. Claude Haiku 4.5 got 5 correct and 5 incorrect. Claude Sonnet 5 and Claude Opus 5 each got all 10 correct. No verdict came back `unknown`. Results will differ on newer models, and the scores belong to that one eval run.